**If–then rules for `evaluated_permission` in Claude Managed Agents (TypeScript SDK, beta)**

Every tool call that a Managed Agents session streams to the client has an `evaluated_permission` field. The rules below tell a TypeScript event loop how to react.

**If the event is `agent.tool_use` or `agent.mcp_tool_use` and the value is `"ask"`,** the call is paused until the client sends a `user.tool_confirmation`.

**If the event is `agent.custom_tool_use`,** the same field determines whether the client runs the tool. The tool's name is in `event.name` and its arguments are in `event.input`.

**If the permission policy is `auto`,** keep the approval code anyway. The value `"ask"` appears under `always_ask`, and it also appears under `auto` whenever no determination was made.

**If the session tool runner is executing your custom tools,** add the custom event to the approval branch. The runner (`client.beta.sessions.events.toolRunner`) sends results but no confirmations, and the basic loop lists only the first two event types. Confirm the call and let the runner execute it.

**If the session reports `session.status_idle` with stop reason `requires_action`,** it is waiting on you, and leaving the loop would abandon the turn.

```typescript
loop: for await (const event of stream) {
  switch (event.type) {
    case "agent.tool_use":
    case "agent.mcp_tool_use":
    case "agent.custom_tool_use": // added for use with the runner
      if (event.evaluated_permission === "ask") {
        await client.beta.sessions.events.send(session.id, {
          events: [{
            type: "user.tool_confirmation",
            tool_use_id: event.id,
            result: (await approve(event)) ? "allow" : "deny",
          }],
        });
      }
      break;
    case "session.status_idle":
      if (event.stop_reason.type !== "requires_action") break loop;
      break;
    case "session.status_terminated":
      break loop;
  }
}
```

Here `approve()` is written by the developer and should yield a denial when the run is unattended. The label `loop` names the `for await` statement so that `break loop` exits it from inside the `switch`.